Designers in a busy critique channel on Slack feel that Claude chimes in too often, and one of them is drafting an IT request about it. No ticket is needed unless member edits are blocked. With Claude Tag (Claude in Slack, on Team and Enterprise plans), anyone in the channel can turn the volume down by telling Claude Tag there. A channel member who is in the Claude organization can also change `How Claude participates` on the channel's Configure page. An Owner or, on Enterprise, a Claude Tag admin (a member whose custom role has the `Claude Tag Admin` permission) can change it on the channel's page in Organization settings. Whichever route is used, the change applies to everyone's threads in that channel. When `Channel member edits` is set to `Block`, the two member routes are closed.